**Letting Claude omit an argument**

Sometimes Claude should be able to call a custom tool in the Claude Agent SDK without supplying every argument, with your code filling in a fallback value. The fallback belongs in the handler, while the schema marks the argument as one that can be left out. A TypeScript schema does this with Zod's `.optional()`. Python's simple dict schema demands all of its keys, so a Python tool switches to JSON Schema, omits the name from `required`, and fetches it with `args.get()`. The result is an optional parameter.